**My research agent runs on Claude Managed Agents, and I'd like it to pass the boring reading to something cheaper and the tricky bits to an expert agent. Is there a built-in way, and can I watch what those helpers do?**

That's what a roster is for. In Claude Managed Agents (beta), you list the helpers in `subagents.predefined_agents` inside a `multiagent` block of type `multiagent_20261001`. The agent then hands well-scoped tasks to those cheaper workers or specialists, each of which has its own system prompt and tools.

For visibility, every roster agent works in its own session thread, a context-isolated event stream that you can list and stream. The delegating agent can also have an advisor, which it consults mid-turn. Amazon Bedrock differs: it takes only the older `coordinator` type and has no advisor models.